Whether a Claude model is deployed in the subscription decides your response to one Azure linking failure in the Verification Portal for Claude Platform. An empty subscription needs a deployment followed by a new link attempt, while one that already has a model needs your account team. Businesses whose own customers reach Claude through their product shouldn't relink at all and should contact the account team. The failure appears after access is verified, as “No Claude usage found in Microsoft Foundry for this subscription”.